File operations form one group of built-in tools in Claude Managed Agents, Anthropic's beta harness for autonomous agents. The group covers read, write, edit, glob and grep, and all five act on files in the sandbox, the cloud or self-hosted place where a session runs. Because these tools ship with the harness, a developer does not have to build a tool execution layer so that Claude can open, create, change or search files.